Forward compatibility in Inference hooks (Claude Enterprise only) requires your AI security server to read what it knows in a frame, the request body Anthropic sends for a verdict, and skip the rest. It must ignore unknown fields anywhere, unknown `metadata` keys, new `source.application` values, content blocks and labels whose `type` is unrecognized, and messages whose `role` is neither `user` nor `assistant`. An unfamiliar field or block type is never grounds for rejection. A tool's arguments in `input` fall outside this rule: they aren't protocol fields, so scan them.